**Q: If I remember right, the sample hiring report from the cookbook's chief of staff agent doesn't stop at yes or no and also has rules for when to hold off or cancel. Correct?**

Yes. The sample report `hiring_decision.md`, in the Claude Agent SDK chief of staff agent example of anthropics/claude-cookbooks, has a three-tier decision framework for the fictional TechStart Inc:

- **"GO if"** lists July/August revenue growth above 12% month over month, an Engineering Manager hired, Series B fundraising conversations initiated, key engineer retention secured, and cash above $9M.
- **"PAUSE if"** lists growth under 10% for 2 consecutive months, cash runway below 15 months, and major customer churn (over 5% in a single month).
- **"ABORT if"** lists negative revenue growth, runway below 12 months, and a critical engineer's resignation.

These thresholds are sample data.